During a festival's ticket sale, an operator removes the seat-hold tool from the agent because the venue's system is down. One hold was still waiting for an answer. The backend replies a minute later, and the reply has no effect.

In Claude Managed Agents sessions created with `async_tools={"type": "enabled"}`, the server can close a call before you answer it. Removing a waiting call's tool from the primary thread's agent closes that call, and the script that made it continues. The server also closes a script's open calls when it ends the script, such as when the agent ends it or at a `user.interrupt`, which ends all scripts on the threads it reaches.

For a closed call the server writes an error result and ignores a later answer. For a custom tool like the seat hold, that result is a `user.custom_tool_result` that your code didn't send.